A desktop tool for genealogy hobbyists transcribes old letters with Claude whenever the user clicks a button. The developer wants network connections released as soon as a job ends, and has been deleting the client variable in the hope that Python cleans up promptly.

What she is relying on is the default of the Anthropic Python SDK: the underlying HTTP connections are closed whenever the client is garbage collected. To choose the moment herself, she has two explicit options. She can call `.close()` on the client when the job finishes, or she can create the client in a context manager, which closes the HTTP client automatically on exit.

```python
from anthropic import Anthropic

with Anthropic() as client:
    message = client.messages.create(
        model="claude-opus-5-6",
        max_tokens=1024,
        messages=[{"role": "user", "content": "Hello, Claude"}],
    )

# the HTTP client is closed here
```